A SessionStart hook in Claude Code can sync a skill repository that has one `SKILL.md` at its root and then return `reloadSkills`, which requests a re-scan of the skill directories. The script pulls the existing copy and clones if the pull fails:

```bash
#!/bin/bash

git -C ~/.claude/skills/team-skills pull --quiet 2>/dev/null || \
  git -c protocol.file.allow=never clone --quiet https://git.example.com/your-org/team-skills.git ~/.claude/skills/team-skills

echo '{"hookSpecificOutput": {"hookEventName": "SessionStart", "reloadSkills": true}}'
```

Replace the placeholder URL with your repository's HTTPS or SSH URL. Cloning from a folder path isn't possible while `protocol.file.allow=never` is in the command.